**Q: Claude asked to call my tool through the Messages API. What do I send back, and when does the loop end?**

Append the response's `content` as an assistant message, collect its `tool_use` blocks, run each tool, and return one user message of `tool_result` blocks. In the Anthropic Python SDK, with your own `execute_tool` function:

```python
messages.append({"role": "assistant", "content": r.content})
calls = [b for b in r.content if b.type == "tool_use"]
messages.append({"role": "user", "content": [
    {"type": "tool_result", "tool_use_id": tu.id,
     "content": execute_tool(tu.name, tu.input)}
    for tu in calls
]})
```

The loop in the Claude Cookbook's cost optimization guide (August 9, 2026) stops when a terminal decision tool such as `approve_claim` is called, when no tools are called, or at `max_turns` (default 6).